**Q: In the S&P Global earnings preview I assumed only numbers need citation links, and a line like "management flagged tariff headwinds" can stay plain text. True?**

That is mistaken. S&P Global's earnings-preview-beta report template requires a link on every factual claim in the report body, qualitative as well as numeric, whether it appears in narrative, bullets, table cells or blockquotes. The wrapper is `<a href="#ref-N" class="data-ref">CLAIM TEXT</a>`, and the `ref-N` ID must match a row in the Appendix table. For a qualitative claim, wrap the key phrase:

```html
<a href="#ref-25" class="data-ref">management flagged tariff headwinds</a>
```

Chart axis labels and tooltips are exempt. Assign IDs in sequence (`ref-1`, `ref-2`, ...) while writing, and reuse one ID when the same underlying claim is referenced more than once.